`input_tokens` at the top of the `usage` object is not a prompt size when a Messages API request includes the beta advisor tool. It totals the input of all executor iterations, the passes the executor model makes before and after consulting the advisor model. Each pass re-sends the growing conversation, including what earlier passes wrote, so the total exceeds any single prompt. Two passes of 412 and 1,348 input tokens, for example, report as 1,760. Cost-tracking logic should read the per-iteration breakdown in `usage.iterations`.